**Q: Porting our Access Transparency fetch to a new HTTP client. Exact URL, params and headers?**

Access Transparency events, the records of Anthropic personnel viewing your content, come from the Compliance API Activity Feed. Send a `GET` to `https://api.anthropic.com/v1/compliance/activities`, filtered with `activity_types[]=anthropic_access`:

```bash
curl --fail-with-body -sS -G \
  "https://api.anthropic.com/v1/compliance/activities" \
  --data-urlencode "activity_types[]=anthropic_access" \
  --data-urlencode "limit=50" \
  -H "x-api-key: $ANTHROPIC_COMPLIANCE_ACCESS_KEY" \
  -H "anthropic-version: 2026-10-21"
```

The Compliance Access Key goes in `x-api-key`, and the version header is `anthropic-version: 2026-10-21`. The `limit=50` value is just an example. Everything else matches the rest of the Activity Feed: pagination is shared, `created_at.gte` and `created_at.lt` filter by date range, and the response envelope has `has_more`, `first_id` and `last_id`. The Compliance API must be on for you to read the events.